The region of an Enterprise Frontier Safeguards customer-owned S3 bucket (beta) sets where AWS stores the bucket's objects. It has no effect on where model inference runs or where Anthropic processes your data. Create the bucket and its KMS key in one of seven regions: `us-east-1` (recommended), `us-east-2`, `us-west-2`, `eu-central-1`, `eu-west-1`, `ap-northeast-1`, or `ap-southeast-2`. Once chosen, a bucket's region can't be changed.